Minutes after an administrator tidied up an old certificate entry in claude.ai, a furniture retailer's inventory assistant stopped reaching its warehouse tools. The administrator had been cleaning up after a different install's wrong tunnel ID, and every request through the inventory install began failing at once.

This matches how Claude Enterprise MCP tunnels treat a revoked certificate authority (CA). Once a CA is revoked, requests fail immediately on any install that still uses it. The failures last until one of two things happens: an Owner (Owner or Primary Owner) adds the CA again, or the CA is replaced.

For the retailer, the Owner can open the tunnel's page from **Organization settings > Tunnels** and add the CA back, or the team can replace it. Printing and comparing the installs' CA fingerprints before revoking would have shown that the inventory install still depended on that CA.